**An old tutorial told me to set a token allowance for Claude's reasoning. I want Claude Fable 5.1 to dig deeper on hard problems. Same trick?**

No, that tutorial describes extended thinking, the manual mode in which you set `budget_tokens` yourself. It is a feature of earlier models. Claude Fable 5.1 has a single thinking mode, adaptive thinking, in which the model decides how much to think. That mode is always on.

The control you have is the `effort` parameter, which steers how deeply Claude Fable 5.1 thinks. On the Claude API its default for this model is `high`, so a request that omits it already starts at that level. Change `effort` when you want a different thinking depth, and leave `budget_tokens` to code written for the earlier models.